**We implemented MCP Tasks and hit a few unclear spots in the lifecycle. Does the working group have to fix every such issue before it calls the job done?**

Not necessarily fix, but it does have to address the blocking ones. The success criteria of the Model Context Protocol (MCP) Tasks and Events Working Group cover lifecycle ambiguities and conformance gaps that block the stabilization of Tasks, the `io.modelcontextprotocol/tasks` extension for durable asynchronous execution. Each such blocker must be either resolved or explicitly dispositioned. The criterion applies to issues that stand in the way of stabilization. Collecting implementation feedback and resolving ambiguities are both within the group's scope.